While wiring up a recipe-scaling helper for a catering business, a developer writes the HTTP body for creating his Claude Managed Agents configuration. Out of habit from another service, he nests every setting under one wrapper key named `agent`. That shape does not match the API. In Managed Agents, the agent object (the persisted configuration that sessions reference by ID) is flat. `model`, `system`, `tools` and the remaining fields sit at the top level of the object, with no `agent:{}` sub-object around them. He removes the wrapper and sends this body to `POST /v1/agents`:

```json
{
  "name": "Recipe scaler",
  "model": "claude-opus-5-6",
  "system": "Scale recipes to the requested number of guests."
}
```

Fields that he adds later, such as `tools`, `skills` or `metadata`, go beside `name` and `model` at that same level.